**What do Skills give me besides a smaller prompt?**

*Claude can already write code. I've had it generate file-building scripts before, so why bother with a Skill for documents?*

The main extra is tested code. Skills, available in beta on the Claude API, bundle helper scripts that are known to work alongside their instructions and resources. The Claude Cookbook Skills tutorial of October 14, 2025 lists three benefits that follow. Reliability improves because the scripts have already been proven. Claude saves time because it reuses established code patterns and does not have to generate the code from scratch. The output is also more consistent and professional. For document work, Anthropic maintains pre-built skills such as `xlsx`, `pptx`, `pdf` and `docx`.